**Q: Checking my understanding: pipeline is the part of the Meerko plugin that shows where my prospects stand, correct?**

Correct. In Meerko, the outbound email plugin on the Claude marketplace, pipeline is the status view. The listing describes it this way: "See who's interested, booked and won, and what needs you." That gives you three groups, the interested, the booked and the won, along with whatever is waiting for your attention. It uses the Meerko MCP server, as the plugin's other components do.

Other jobs have their own components in Meerko: find-leads builds lead lists, write-sequence drafts email sequences, and triage-replies sorts new replies and drafts answers.